**Adding a plugin version and listing existing versions**

A new version of an organization's plugin is added with a POST to /v1/organizations/plugins/{plugin_id}/versions, which gives back a `BetaPluginVersion`. A GET on that path gives back the plugin's versions as `SyncPageCursor[BetaPluginVersion]`. Updating or deleting a version has no method in the Anthropic Python SDK. The two beta calls, each taking the plugin ID first, are `create(plugin_id, **params)` and `list(plugin_id, **params)` on `client.beta.organization.plugins.versions`.

```python
# client: an SDK client; each dict: request parameters
versions = client.beta.organization.plugins.versions
existing = versions.list(plugin_id, **list_params)   # GET
added = versions.create(plugin_id, **create_params)  # POST
```